A Go middleware for a real-estate listing app adjusts nested values in requests just before they go to the Claude API. Its author has written a chain of `if` statements, one for each variant that a value might take, to reach a property buried inside.

In the Anthropic Go SDK these values are request unions: structs with one `Of`-prefixed field per variant, of which only one is non-zero. The union struct has methods that reach its subproperties. Each method returns a pointer to the value if it is present, so the code checks for nil and then writes through the pointer. With an illustrative union named `animal`, whose `OfCat` variant has an owner with an address:

```go
// Mutating a field
if address := animal.GetOwner().GetAddress(); address != nil {
	address.ZipCode = 94304
}
```

The methods are called on the union itself, and the assignment runs only when an address is present.